**What is Send, the plugin I keep seeing in the Claude marketplace?**

Send is a plugin listed in the Claude marketplace on claude.com. Its job is publishing: you create any HTML in Claude, and Send turns it into a sharable link that other people can open. The listing's tagline puts the division of work in two sentences: "Create HTML in Claude. Share it with Send." Claude is where the HTML gets made, and Send handles the step of putting it at a link. The listing does not limit this to one kind of page, since it says "any HTML."